**The Caution result for programs, archives, and macro-capable Office files**

**Caution** is the result that skill scanning in Claude Desktop on third-party (3P) gives when the rest of a skill or plugin passes but it contains programs, compiled libraries, archives, or Office files that can hold macros, such as `.docm`. The scan can't open these files. In the scan record, which Claude Desktop sends to your OpenTelemetry collector, the summary then begins with "The scan couldn’t open every file." The app saves such skills from version 20.3155.0 and such uploaded plugins from 20.10192.0.